# How to install the standing routines in Anthropic's oncall-kit

Anthropic's oncall-kit, a reference implementation on GitHub that is not maintained, puts Claude in a team's incident channel. Its standing work lives in `templates/routines.md` as routines, which are instructions to Claude that run on a schedule or on an event.

**1. Let setup fill in the template.** Phase 4 of the oncall-setup skill (a skill is a markdown instruction file for one job) supplies your channel names, cadences and `STACK.md` bindings. `STACK.md` is the generated file that maps each capability, such as the pager or log store, to the tool your channel has connected.

**2. Paste each routine yourself.** A human posts every routine into the channel, because the kit never installs standing work the channel didn't see.

**3. Check every schedule for a timezone.** Write it in the form "9am {{TZ}}". A schedule with no timezone defaults to UTC.

**4. Begin with read-only routines.** The weekly handoff, routine 1, is one of them. It has Claude run the handoff skill over the past week and post the result:

```
@Claude every {{Monday at 8am {{TZ}}}}, run the handoff skill from the repo
for the past week and post the result here.
```

**5. Run the alert-watch routine in shadow.** Routine 2 normally posts each diagnosis in the alert's own thread. For the shadow period, change "post ... in its thread" to "post ... in {{#review-channel}}", and grade the diagnoses daily per `eval/replay.md`.

**6. Leave paging until the end.** The template says order matters: read-only routines come first, and paging comes last, after the shadow period.